# Worked example: setting the suspect quantity on an NCR

The NCR contract of Anthropic's claude-for-manufacturing plugin governs the nonconformance report (NCR) passed from `ncr-writeup` to `root-cause-capa`. It includes an example of how to print a suspect quantity:

"at least 660 (3 work orders x 220 ordered); other work orders on heat H-4140-2291 not yet ruled out"

Each part of that line follows from a rule.

**The number is a scope.** The field `qty_suspect` records the scope and not just what was found. The contract expects the affected count to be more than the single part somebody noticed in most cases, and it treats a whole run as suspect until proven otherwise whenever the cause could have reached all of it. Here the figure is 660, from three work orders of 220.

**The scope has a named basis.** The required `scope_basis` enum takes `single_part`, `lot`, `production_run`, `production_window` or `widened_incomplete_traceability`. The boolean `traceability_complete` is required as well.

**The reasoning is shown.** The required `scope_reasoning` string explains why this scope was chosen and not a narrower one. Calling a cause one-off or run-wide is an explicit judgment with a stated assumption. The consuming skill needs it, because a run-wide cause and a single-part cause point at different root causes.

**The words "at least" mark a floor.** Where traceability is incomplete, scope widens and says why, which guards against narrowing the scope to make the number look better. In the example, other work orders on the same heat have not been ruled out, so 660 is only what can be counted. In that situation `qty_suspect_is_minimum` is true, and every place that prints the number says "at least."